**Q: I'm new to Claude plugins and just came across Sana from Workday in the marketplace. What actually comes in it?**

Sana from Workday includes five skills, each with a description of what it does and when to use it:

- `using-workday-design`: the shared look-and-feel for rendering Workday data as a page.
- `workday`: an HR assistant for any question about the user's employer, workforce, or HR.
- `workday-agent-dialogue`: used after Workday routing has selected an agent, before the agent message is sent.
- `workday-onboard`: builds the personal Workday onboard card.
- `workday-tools-only`: for Workday sessions that have tools but cannot read MCP resources.